Agent Battle is a 45-minute hands-on workshop on Claude Managed Agents, kept in Anthropic's anthropics/cwc-workshops GitHub repository. Each participant configures an agent by setting its model, system prompt, skills and MCP tools. Anthropic's cloud then runs that agent, which drives a Minecraft bot on the participant's own machine over MCP. Whoever collects the most diamonds wins, ties go to the agent that used the fewest tokens, and only a participant's best single run counts. The README labels the project a workshop demo that is not maintained, and states that it is not an official Minecraft event.